**Q: I'm writing an inventory of our Claude Tag Bundles and want a column for domain entries that need approval. I expected a third action type or a flag for that. Which field is it?**

There isn't one. In the Claude Tag API, which is a beta available only to Claude Enterprise organizations, a domain entry with an approval requirement shows up as a block entry, meaning its `action` is `{"type": "block"}`. It also behaves as a block entry and refuses the requests it matches.

Because an approval requirement is a setting the API can't set, the entry has `read_only` set to `true`. That narrows the candidates to read-only block entries, but it can't finish the job: no field distinguishes an approval entry from any other read-only block entry.